**Remote MCP server or GitHub repo: the two submission routes to the Claude directory compared**

A developer submitting a plugin to the Claude directory, where plugins for Claude are listed, picks one of two routes in Anthropic's submission portal.

| | Remote MCP server | GitHub repo |
|---|---|---|
| What the developer does | Points the portal at the server | Submits the repo |
| What the submission consists of | A remote MCP server | A bundle of MCP servers and skills |
| Check on sending | Validated and safety-scanned | Validated and safety-scanned |

The routes differ in what is handed over. Pointing the portal at a remote MCP server identifies that server as the plugin. Submitting a GitHub repo is the route that packages skills alongside MCP servers, so a developer whose plugin combines the two has a matching option.

On the initial check there is no difference between them. Each submission, whichever form it takes, goes through validation and a safety scan as soon as it is sent.

Both routes involve MCP servers, which makes Claude's MCP support relevant to either choice. According to Anthropic's changelog entry titled "Submit plugins to the Claude directory with a new submission portal," Claude supports MCP 2.0, with two extensions: MCP Apps and Enterprise Managed Auth.